# Design note: number in the API, ID in the dialog

A Google Cloud project has both a number and an ID. Setting up customer-owned storage for Enterprise Frontier Safeguards (beta) through the Admin API asks for each in a different place, so our tooling stores both.

**Registration takes the number.** This Python SDK call creates an External Storage, Anthropic's record of the bucket:

```python
client = anthropic.Anthropic()

storage = client.beta.organization.external_storage.create(
    display_name="Claude retention",
    provider_config={
        "type": "gcp",
        "project_number": "123456789012",
        "bucket_name": "acme-claude-retention",
        "region": "us-east5",
    },
)
```

`provider_config` holds four fields: `type` (here `gcp`), `project_number`, `bucket_name` and `region`. The number travels as a string, and a project ID in its place is refused. The region is a single supported one from the Claude Console's **Connect storage** list, never a dual-region or multi-region. A successful response has `type` `external_storage`, `status.type` `pending_configuration`, `setup_template_version` null, and an `id` such as `estrg_01SDCCSbTxrXDpWc1phhtcfK`, which we persist for later steps.

**The download takes the ID.** On the Data retention page, with **Organization** selected and in the Anthropic organization that registered the bucket, **Finish setup** appears beside it. There the operator selects **Terraform**, enters the project's ID, and downloads `customer-bucket-setup-gcs.tf` to an empty folder. The dialog also presents the two `terraform` commands with our values.

**Corrections.** If the registered project number, bucket name or region is wrong and no workspace uses the bucket yet, we delete the External Storage and register again.

**Refusals that other values won't fix.** The tool halts when `error.details.error_code` is `grant_required` (Anthropic hasn't approved the organization for customer-owned storage) or `organization_not_eligible` (Anthropic doesn't offer it to the organization). For the latter, it prints the `message`, which gives the reason or directs us to the Anthropic account team.